On his first day at a logistics company, a new hire named Kwame starts Claude Code with the team's AWS configuration and sees this:

```text
AWS authentication failed · run /login and select "Claude Platform on AWS · refresh credentials", or run `aws sso login --profile myprofile` in another terminal · if credentials are current, check AWS permissions and model access · API Error: 403 ...
```

He asks what triggered it. Claude Code shows `AWS authentication failed` in two cases: the AWS provider returned a 403, or Amazon Bedrock returned a 401. The status code at the end of Kwame's message puts him in the first case.

On Amazon Bedrock, a 403 can mean either an expired security token or an authorization denial, so he should refresh his credentials and, if they are current, check IAM permissions and model access. A Bedrock 401 typically comes from something else in the request path, such as a corporate proxy.